**Non-null `budget` values and which sessions accept them**

A non-null `budget` in an update to a Claude Managed Agents (beta) session is accepted only when that session has a budget at the time of the request. Two consequences follow. A session whose budget was removed can't be given one again, and a session that was created with no budget can't gain one later. Passing `"budget": null` is therefore a one-way operation for the session it is sent to.